`tool_addition` and `tool_removal` blocks, part of the beta mid-conversation tool changes feature in the Claude Messages API, belong in the `content` array of a `role: "system"` message. They can stand alone or sit beside `text` blocks, and the change holds from that point in the conversation onward. The message must meet the usual placement rules for mid-conversation system messages, and it can't directly follow a paused turn.

```json
{
  "role": "system",
  "content": [
    {"type": "tool_removal", "tool": {"type": "tool_reference", "name": "get_weather"}}
  ]
}
```